# Annotated script: a garden-planning chat compacted once (Python SDK, Claude Fable 5.1)

This script checks that thinking in a turn kept after Claude API compaction (beta) still passes the prefix check, the comparison that preserved-thinking models make between returned thinking and its conversation.

```python
import anthropic
from anthropic.types.beta import BetaMessageParam, BetaThinkingConfigParam

client = anthropic.Anthropic()
MODEL = "claude-fable-5-1"
BETAS = ["compact-2026-09-04", "thinking-binding-controls-2026-08-01"]
SYSTEM = "You help plan a vegetable garden. Be brief."
THINKING: BetaThinkingConfigParam = {
    "type": "adaptive",
    "block_binding": {"prefix_mismatch_behavior": "error"},
}

history: list[BetaMessageParam] = []
for question in [
    "Which crops suit a shady bed?",
    "A 7 m by 3 m bed loses a 1 m path along its long side. How many 0.5 m squares remain?",
]:
    history.append({"role": "user", "content": question})
    reply = client.beta.messages.create(
        model=MODEL, max_tokens=8192, system=SYSTEM,
        betas=BETAS, thinking=THINKING, messages=history,
    )
    history.append({"role": "assistant", "content": reply.content})
print(sum(block.type == "thinking" for block in reply.content))

summary = client.beta.messages.create(
    model=MODEL, max_tokens=16000, system=SYSTEM,
    betas=BETAS, thinking=THINKING,
    messages=history[:2], compaction={"type": "summarize"},
)
if summary.stop_reason != "compaction":
    raise SystemExit(f"No summary: {summary.stop_reason}")

third = client.beta.messages.create(
    model=MODEL, max_tokens=8192, system=SYSTEM,
    betas=BETAS, thinking=THINKING,
    messages=[
        {"role": "assistant", "content": summary.content},
        *history[2:],
        {"role": "user", "content": "What should I plant first?"},
    ],
)
print(len(third.input_transformations or []))
```

**The constants.** `MODEL`, `SYSTEM`, `BETAS` and `THINKING` are declared once and reused everywhere, the compaction call included. `BETAS` has two entries because `prefix_mismatch_behavior` needs `thinking-binding-controls-2026-08-01` on top of the compaction header.

**The history.** Storing `reply.content` whole returns the thinking blocks to the model. The first printed number must be at least 1, since the kept turn has to contain thinking.

**The split.** `history[:2]` is the first question and answer, the only part summarized. A `stop_reason` other than `"compaction"` means no summary exists, so the script exits. `history[2:]` follows the block untouched.

**The verdict.** A final `0` on a 200 response means the kept thinking held. Because the setting is `"error"`, a mismatch instead produces a 400 saying the block is bound to a different conversation, with the first failing block's path at the start of the message.